Claude in Slack, introduced by Anthropic on October 1, 2025, does not post straight into a public thread when asked for help there. It drafts its response privately first. The user who asked can then review the draft, edit it or regenerate it before sharing it with the team, which Anthropic describes as staying in control throughout the process.